**Domain check failed once in Claude Code. Is that domain stuck as failed for the session?**

It isn't. The WebFetch tool in Claude Code sends a URL's hostname to `api.anthropic.com` for a domain safety check before it fetches the page, and Claude Code doesn't cache a check that failed. The next fetch of the same domain runs the check again from scratch. That doesn't make rapid retries useful, though. When the failure is the `rate-limited` kind (HTTP `429`), the limit is shared across your network and can stay exhausted for minutes. The message tells Claude that a single later attempt is fine, and that it should stop if that attempt is also rate-limited.